# How Claude Code remembers: CLAUDE.md and auto-memory

Claude Code carries knowledge from one session to the next in two separate ways. One is maintained by people, and the other is saved automatically.

**CLAUDE.md files.** These are instruction files that you maintain by hand. The user-level file is `~/.claude/CLAUDE.md`, and the project-level file is `./CLAUDE.md`. The Claude Code team recommends one shared `CLAUDE.md` at the root of the repository, checked into git, with every teammate contributing. Its key practice is to add an entry whenever Claude does something incorrectly, so that the error is not repeated. You do not have to phrase the rule yourself. Finish a correction with "Update your CLAUDE.md so you don't make that mistake again," because Claude is very good at writing rules for itself.

**Auto-memory.** This part of Claude Code's built-in memory system saves preferences, corrections and patterns between sessions automatically. The `/memory` command configures the memory system. Memories are stored under:

```
~/.claude/projects/<project>/memory/
```

Each git repo root gets one directory there, kept apart from both `CLAUDE.md` files.

| | CLAUDE.md | Auto-memory |
| --- | --- | --- |
| Upkeep | By hand | Automatic |
| Location | `~/.claude/CLAUDE.md` or `./CLAUDE.md` | `~/.claude/projects/<project>/memory/` |

**An advanced variant: a notes directory.** One engineer on the Claude Code team tells Claude to maintain a directory of notes for every task and project and to update it after every pull request (PR). That engineer then points `CLAUDE.md` at the directory.